A business analyst building a usage report wants to show how many conversations each Claude project holds. One project shows exactly 5,000, and he asks whether that number is the real total and what it is counting.

Two fields in the Claude Compliance API's project details answer this together. The boolean `is_coordinated` states what kind of conversations the project has: true means remote sessions, false means chats. The number `chats_count` then counts those conversations. For an ordinary project it counts chats. When `is_coordinated` is true it counts remote sessions, and only up to 5,000.

So the analyst should check `is_coordinated` before labeling the column. If it is true and `chats_count` reads 5,000, the count has reached its limit, and the project may contain more remote sessions than the field shows.